**Setting budget and creative for a new Meta campaign in QuickDesign**

To launch a new Meta campaign from QuickDesign designs, the user supplies an ad account, page, campaign name, objective such as `OUTCOME_SALES`, budget, pixel, one or more designs, a caption, a call to action such as `SHOP_NOW`, and a URL. The currency should be checked first in the output of `quickdesign meta accounts`, because a budget of `50` means 50 of that currency's major unit. These values become flags of `quickdesign meta publish`:

```bash
quickdesign meta publish --account act_X --page 1234567890 \
  --name "Summer Sale UGC" --objective OUTCOME_SALES --budget 50 \
  --pixel 987654 --design 1234 --design 5678 \
  --caption "Feel the difference" --cta SHOP_NOW --url https://shop.example.com
```